Ravi builds developer tooling and keeps a skill folder that also serves as a Claude Code plugin. His edits to the instructions take effect right away, but after he changed an agent definition and a server configuration in the same folder, nothing happened.

Claude Code's live change detection for skills covers the text of `SKILL.md`. When a skill folder is also a plugin, changes to `.mcp.json`, `agents/`, and `output-styles/` don't apply until he runs:

```
/reload-plugins
```

Edits under `hooks/` require the same command, with a single exception: a mod's module file, when it reloads on its own.

For Ravi, saving `SKILL.md` is enough for instruction changes, while his edits to `agents/` and `.mcp.json` call for `/reload-plugins`. Live detection itself is off in bare mode, where Claude Code doesn't watch skill directories.